# LEDGER and ASSETS reports in TRES Finance compared

Each report in the TRES Finance catalog has an `entitiesType`, which decides the GraphQL query that triggers its export, and an `exportFormat`, which names the report itself. The tres-report-create skill in the TRES Finance plugin for Claude Code lists both. Its two largest groups are LEDGER and ASSETS.

**Query.** LEDGER exports go through `transaction`. ASSETS exports go through `organizationBalance`, the query also mapped to BALANCE and HISTORICAL_BALANCE. The other mappings are `internalAccount` for ACCOUNTS and GENERAL, `stakingYieldRecord` for STAKING_DATA, `auditLog` for AUDIT_LOG and `loginHistoryExport` for LOGIN_HISTORY. The skill runs the query with the MCP `execute` tool, checking it first with `validate_query` if unsure.

**Dates.** LEDGER shares date-range handling with AUDIT_LOG: both accept ISO 8601 values in `timestamp_Gte` and `timestamp_Lte`. "Q1 2025", for instance, becomes Gte `2025-01-01T00:00:00Z` and Lte `2025-03-31T23:59:59Z`.

**LEDGER reports**

| Report | exportFormat |
|---|---|
| Transaction Ledger | BASIC_RAW_TRANSACTIONS |
| Realized Gains & Losses | EXTENDED_RAW_TRANSACTIONS |
| Cost Breakdown Raw Transactions | COST_BREAKDOWN_RAW_TRANSACTIONS |
| Rollup Breakdown (needs extra parameters) | ROLLUP_BREAKDOWN |
| Ledger Reconciliation | RECONCILIATION |
| Cost Basis Roll Forward | COST_BASIS_ROLL_FORWARD |
| Asset Roll Forward | ASSET_ROLL_FORWARD |
| ERP Pre-Sync | PRE_SYNC_JOURNAL |
| ERP Post-Sync | POST_SYNC_JOURNAL |
| MT940 Statement | MT940 |

**ASSETS reports**

| Report | exportFormat |
|---|---|
| Asset Balances | RAW_BALANCES |
| Asset Balances V2 | RAW_BALANCES_V2 |
| Asset Balances - Archives (special handling) | ARCHIVED_BALANCES |
| Balance Trends | BALANCE_TRENDS |
| Wallet Balances | INTERNAL_ACCOUNTS_BALANCES |
| Cost Basis Stack Per Asset | COST_BASIS_STACK_PER_ASSET |
| Asset Fiat Values | DAILY_ASSET_PRICING |
| Revaluation Report | REEVALUATION |

Names can cross the groups in ways that mislead: Asset Roll Forward is a LEDGER report, while Cost Basis Stack Per Asset is an ASSETS report.